**Q: We cover software, payments and marketplace names. Which KPIs would Claude benchmark them on under the competitive-analysis skill in Anthropic's financial-services repo?**

Each of the three has its own row in the Step 0 table of the skill in anthropics/financial-services.

For SaaS companies, the skill lists ARR (annual recurring revenue), NRR (net revenue retention), CAC payback (CAC being customer acquisition cost), LTV/CAC (lifetime value over CAC) and Rule of 40.

For payments, it lists GPV (gross payment volume), take rate, attach rate and transaction margin.

For marketplaces, it lists GMV (gross merchandise value), take rate, buyer/seller ratio and repeat rate.

Take rate is the one metric shared by the payments and marketplace rows. Whichever set applies, Claude is to use it consistently across every competitor.